A developer on a satellite-image tiling service assumed that a long directory listing would be trimmed somewhere on the way to Claude. Instead, the request carrying several hundred thousand tile filenames was rejected.

With the bash tool (`bash_20250124`), the application runs each command that Claude requests and sends the output back in a `tool_result` block. The Claude API does not truncate tool results; it rejects an oversized request. Shortening the output is therefore a step in the application, done before the result is returned. In Python:

```python
def truncate_output(output, max_lines=100):
    lines = output.split("\n")
    if len(lines) > max_lines:
        truncated = "\n".join(lines[:max_lines])
        return f"{truncated}\n\n... Output truncated ({len(lines)} total lines) ..."
    return output
```

This version keeps the first 100 lines and appends a marker with the total line count, so the returned text shows that it was cut.